# A pairing conversation about missing tool calls and mismatched costs

Two engineers were debugging a Python client for a Claude Managed Agents multiagent session (beta; the SDK sets the `managed-agents-2026-04-01` header). In such a session a coordinator delegates to subagents, each in its own thread.

**Ines:** The research subagent clearly ran searches, yet my log shows only its report.

**Tomas:** You logged the session-level stream, the primary thread. It holds the coordinator's trace, thread status transitions and messages between threads. It doesn't carry every subagent tool call. Fetch that thread's history with `client.beta.sessions.threads.events.list(thread_id, session_id=session_id)`.

**Ines:** I passed the session ID first, like in the URL.

**Tomas:** That suits `.list(session_id)` only. For `.retrieve`, `.archive`, `.events.list` and `.events.stream`, lead with the thread ID and give the session as a keyword.

**Ines:** And to watch it while it works?

**Tomas:** Open the per-thread stream, `GET /v1/sessions/{sid}/threads/{tid}/stream`, and stop at the thread's idle event:

```python
stream = client.beta.sessions.threads.events.stream(
    thread_id, session_id=session_id
)
for event in stream:
    if event.type == "session.thread_status_idle":
        print(event.stop_reason)
        break
```

Check `stop_reason` as you would on the session-level idle. `budget_reached`, for instance, means the thread paused at the session's shared budget.

**Ines:** One more. I summed `usage.list_cost` across threads and it differs from the session's figure.

**Tomas:** That is expected. The session figure adds session running time, and every figure is rounded independently. A thread may also have no `usage` or `stats`, as both are optional. Report the session-level `usage.list_cost`, which is authoritative.